A network planner is estimating traffic to the server that stores 120 company skill files. He expects quiet days, but he sees bursts at times when many staff open Claude in PowerPoint.

The company uses Claude for M365 through a third-party platform, and a bootstrap endpoint lists the skills in a `skills` array. When the pane loads, it holds no copies, so it downloads the `url` of each skill within the limit of 200. That explains the bursts.

Later reloads of the array, including the one at each scheduled bootstrap call, are lighter. The add-in again downloads each `url` within the 200 but skips two kinds of entry: those with inline `content`, and those whose `sha256` (the file's SHA-256) is the same as when the pane last loaded that skill. Giving every `url` entry a `sha256` reduces traffic on reloads, though not on pane loads.